The Max plan for Claude costs $100 a month, as stated in Anthropic's changelog on October 30, 2026. It includes five times the usage of Claude's Pro plan, and that multiple is given for two periods: every five hours and every week. Max is a different plan from Ultra, which is the new name for Max 20x.